**`kubectl`, Helm, cosign and OpenSSL: the MCP tunnel toolset**

`kubectl`, Helm, cosign and OpenSSL are the tools an engineer needs to deploy the Claude Enterprise MCP tunnel stack on Kubernetes. Three carry version requirements: Helm must be 3.19 or later, cosign must be 3 or later, and OpenSSL must be version 3. The Kubernetes cluster itself needs capacity for three pods, each requesting 1 CPU and 1 GiB of memory. Two of those pods run normally, and the third appears during a rollout.